**Does the customer ever need the Claude Console to set up a key?**

No. When a platform's customer reaches a Claude Console instruction in a customer-managed encryption key (CMEK) guide, or a part headed "In Claude", they pass over it because the platform company handles it. What the customer does is make a new key in their own AWS, Google Cloud or Azure account and send the details back. Registration with Anthropic is then the platform's task, after which Anthropic encrypts certain data at rest with the key. This is how a customer-held key for Enterprise Frontier Safeguards (EFS) on Claude Platform gets set up.